A Claude Code plugin command declared in the manifest's `commands` object map gets its text from a file or from inline Markdown, never from both. An entry in `plugin.json` that provides the two together fails validation, and so does an entry that provides none. In this map, `status` reads a Markdown file through a path relative to the plugin root, and `about` is written inline. The file form uses the field `source`, and the inline form uses `content`.

```json
{
  "commands": {
    "status": { "source": "./commands/status.md", "argumentHint": "[env]" },
    "about": { "content": "Explain what this plugin provides." }
  }
}
```